The 10x Genomics extension in the Claude Desktop App covers four kinds of tasks through natural language prompts: uploading data, configuring and launching Cell Ranger pipelines, monitoring analysis status, and downloading results. These prompts take the place of command-line tools or web interfaces. A researcher with a 10x Cloud Analysis account describes the step they want in ordinary words while chatting with Claude.